**My Claude Managed Agents session is busy working and I just noticed it's missing a tool. Can I swap the tool list right now, and will the agent keep the fix?**

Not right now, and the saved agent won't keep it. UpdateSession (`POST /v1/sessions/{session_id}`) can change `agent.tools` or `agent.mcp_servers`, but the session has to be `idle` for that update, so wait until it is.

The change is a session-local override, meaning it applies to that single session and to no other. If the saved agent configuration itself is what needs the tool, edit it with UpdateAgent (`POST /v1/agents/{agent_id}`). In the Python and TypeScript SDKs the two calls are `client.beta.sessions.update` and `client.beta.agents.update`, both of which add the `managed-agents-2026-04-01` beta header automatically.